**Uploading a file to Claude through Microsoft Foundry. Same `Authorization: Bearer` header as the regular Claude API, I assume?**

The Microsoft Foundry example does it differently: it authenticates with an `api-key` header rather than `Authorization: Bearer`. The URL changes too, with your Foundry resource name in the hostname and `/anthropic` ahead of the Upload File path `/v1/files`:

```bash
curl https://$ANTHROPIC_FOUNDRY_RESOURCE.services.ai.azure.com/anthropic/v1/files \
    -H 'Content-Type: multipart/form-data' \
    -H 'anthropic-version: 2026-10-21' \
    -H "api-key: $ANTHROPIC_FOUNDRY_API_KEY" \
    -F 'file=@/path/to/file'
```

Set `ANTHROPIC_FOUNDRY_RESOURCE` and `ANTHROPIC_FOUNDRY_API_KEY` before running it, and replace `/path/to/file` with your file. The key goes after `api-key:` on its own, with no `Bearer` prefix. The content type, version header and `file` form part are the same as in a direct Claude API upload.